Before a partner meeting, an associate needs to find last month's decisions and her own rough jottings on an acquisition, and she isn't sure where they were saved. The `matter-workspace` skill of the corporate-legal plugin in Anthropic's claude-for-legal repository keeps all matter data under `~/.claude/plugins/config/claude-for-legal/corporate-legal/matters/`, with one folder per matter named by its slug (a short lowercase name):

```
matters/
└── <slug>/
    ├── matter.md
    ├── history.md
    ├── notes.md
    └── outputs/
```

`matter.md` records the client, counterparty, matter type, key facts and overrides. `history.md` is a dated log of events, decisions, drafts and reviews, so last month's decisions belong there. Her jottings belong in `notes.md`, which holds free-form working notes. The `outputs/` subfolder is optional and holds what the plugin's skills produce for that matter.